Daniel's Claude Code mod started with the three required files. He has now begun using `$.state` in it and plans to add his own namespace to the mods API, and he wonders whether the layout needs anything more. It does. A mod that uses `$.state` or adds a namespace needs a types file that declares its `PluginState` values and any namespace it adds.

The file goes at `types/index.d.ts`, unless the `types` field in the plugin manifest, `.claude-plugin/plugin.json`, names a different path. Daniel can leave `types` out of the manifest only on Claude Code v2.1.299 or later. Because some of his teammates run older builds, he names the path in `types` explicitly. A mod that neither uses `$.state` nor adds a namespace doesn't need this file.